To identify which MCP tunnel to fetch from Anthropic's Admin API, a caller puts the tunnel's ID into the URL as a string, and that value is the `tunnel_id` path parameter, the only one the request has. An optional string may be sent in `anthropic-version`, while `anthropic-beta` takes an array whose items are of type `AnthropicBeta`. These inputs describe Get Tunnel (`GET /v1/organizations/tunnels/{tunnel_id}`), a deprecated endpoint due for removal once its migration window closes.